A podcast hosting company's deploy script refuses a container image, claiming that nobody signed it. The developer wrote the script long ago and isn't sure which tool version, address or digest it uses.

The image is part of a Claude Enterprise MCP tunnel release, which connects Claude to the company's MCP server. Cosign, the verification tool, printed `no signatures found`. Three checks come first:

1. Cosign is version 3 or later.
2. The address is the public one on `us-docker.pkg.dev`.
3. The digest matches the one in the MCP tunnel releases list.

After correcting whatever is off, the developer verifies again. If cosign still reports `no signatures found` once all three checks hold, the image or chart must not be installed or run, and the developer contacts the Anthropic account team.